**Finding a worked moderation example that uses Claude**

A developer who has read about moderating user-generated content with Claude, Anthropic's large language model, may want to look at an example implementation before writing one. Such an example exists at https://platform.claude.com/cookbook/misc-building-moderation-filter. That page is part of the Claude Cookbook, where it is known as the content moderation recipe.